At a small accounting firm on the Team plan, Raúl Garcia had already silenced Claude in Slack channels by turning off **Respond in channels**. A week later a colleague mentioned she was still chatting with Claude privately in Slack, and Raúl realized those conversations had never stopped.

In Claude Tag, Claude's Slack integration, one-to-one direct messages from members who have connected a Claude account are governed by their own setting. To stop them, Raúl does three things:

1. Go to `claude.ai/admin-settings/claude-tag`.
2. Click **Edit** on the **Direct messages** row.
3. Turn off **Allow direct messages**.

These steps are for members with a connected Claude account. Direct messages from members who haven't connected one are handled separately.